Choosing a different model for a single Agent tool call became possible again in Claude Code on March 10, 2026, when version 2.1.72 brought back the tool's `model` parameter for per-invocation overrides. That version also supplied a way out of an `EnterWorktree` session. Leaving such a session was the job of a newly added tool named `ExitWorktree`.